`client.on()` is the event subscription method of Component View, the embeddable UI option of the Zoom Meeting SDK for Web. It is called on the client that `ZoomMtgEmbedded.createClient()` returns and takes an event name plus a callback that receives a `payload`. The web reference of the Zoom plugin in Anthropic's knowledge-work-plugins repository shows three event names: `connection-change`, whose payload carries the state in `payload.state`; `user-added`, fired when a user joins; and `user-removed`, fired when a user leaves.

```javascript
const client = ZoomMtgEmbedded.createClient();

client.on('connection-change', (payload) => {
  console.log('Connection state:', payload.state);
});
```